**Q: One of our members built their own Claude plugin and has been passing it around. How can I see who they've shared it with?**

Call List Plugin Shares, a beta organization endpoint in the Claude API. For a member-owned Plugin, it lists the shares that the Plugin's owner has given, with the most recently granted first:

```
GET /v1/organizations/plugins/{plugin_id}/shares
```

A share can have one of three kinds of recipient. The owner may have shared the Plugin with every member of the organization, with an RBAC (role-based access control) Group, or with one individual member. Put the member-owned Plugin's ID in place of `{plugin_id}`.